A project planner at a fleet-tracking company is estimating effort for model-driven security scanning. He needs to know which tasks are paid for once and which come back on every pass.

Anthropic's guide "Using LLMs to secure source code" (May 27, 2026) splits its six-step find-and-fix loop along that line. Two steps are setup: building a threat model, which decides what counts as a vulnerability, and building a sandbox, which isolates agents and proves exploits. These are typically done once per codebase and revisited when the underlying system changes.

The other four steps repeat against the code: discovery, verification, triage and patching. Anthropic calls this cycle the defender's loop and describes threat modeling and sandboxing as a one-time investment that powers it. The planner's schedule therefore lists the two setup steps up front, again after a system change, and the four loop steps on each run.